"More reasoning can't score worse, so I'll run the two extremes and interpolate," says the developer of a spreadsheet-formula helper on the Claude API. She plans to draw a straight line between the lowest and highest effort results and pick a setting from it.

Measured results do not support the straight line. Effort curves belong to each Claude model family and are not always monotonic. In one measured family, medium effort scored better than high, and another measured curve had a knee, a bend in the middle that sampling only the endpoints cannot reveal. She should run the intermediate effort level on her own eval before choosing, and check at each step up that realized thinking tokens per case actually changed. A curve measured for one family should not be reused for another.